# Design note: keeping a local copy of Claude API program statuses

**Goal.** Our service stores each customer's standing in Anthropic's Cyber Verification Program and Enterprise Frontier Safeguards. The Claude API reports both on the customer's user profile, in `programs.cyber` and `programs.efs`.

**Rejected: refreshing only when `updated_at` changes.** That RFC 3339 timestamp marks the profile's last modification, and it normally also moves shortly after Anthropic grants or withdraws an approval. Other changes to Anthropic-reported statuses do not always touch it. We read the status fields directly.

**Rejected: filling the table from the list of user profiles.** The list is incomplete in three ways.

1. `programs.cyber` is `null` for a profile with no status in the program, but list and update responses can also show `null`, or a non-`active` status, where retrieval shows `active`.
2. `programs.cyber.tiers` is `{}` in the list. Responses report all tiers or none, so an empty map means "not reported" and never "inactive". Retrieval normally gives a key for every tier.
3. `programs.efs` is `null` for every listed profile. On a retrieved profile it is `null` unless the platform's attestation is in place or the entity has applied to the program.

**Chosen.** The job retrieves each profile individually and writes program data only from those responses. Update responses never overwrite the stored Cyber Verification Program status.

**Matching rows.** We join on `external_user_details.reference_id`, our own reference for the customer. Under the legacy `user-profiles-2026-03-24` and `user-profiles-2026-08-18` beta headers, `external_user_details` is absent and that value is the top-level `external_id`. The `user-profiles-2026-08-18` header also serves `onboarded_at` as `external_user_onboarded_at`. The job sends no user-profiles beta header, which avoids those shapes and is also the condition under which `programs` is present.